The Zoom Video SDK is the wrong tool in two cases, according to the "Custom Meeting UI (Web)" guide in the Zoom plugin for Claude. The first is when the requirement is specifically a Zoom meeting. The second is when the user expects Meeting SDK auth, meeting numbers, passwords, ZAK/OBF rules or webinar behavior. The guide reserves the Video SDK for non-meeting custom session products and directs real Zoom meetings in a web app to Meeting SDK Component View.